Cowork as a separate product and unified Chat and Cowork have different entries in the Compliance API's effective organization settings. Members' access to the separate product, which admins control with Cowork's "Enable for your organization" setting, is read from `cowork_enabled`. The state of the unified experience is read from `chat_cowork_unified_enabled`. To see whether efficient mode is on for that unified experience, check `efficient_mode_enabled`.